**The QuickDesign skill's subtitle pin for text-bearing reference images**

The subtitle pin is an extra prompt line that the QuickDesign skill (anthropics/claude-plugins-community) uses when a reference image contains text, such as signage, product packaging or a mural with words. According to the skill, Seedance 2.0 reference-to-video (R2V) sometimes redraws text extracted from such an image as a caption-style overlay. The pin reads:

```
Only the text that exists in @Image1 itself — no additional text overlays.
```

It is added on top of the standard line "No music score. No subtitles or on-screen text." and does not replace it.